"SDK-validated" describes five arguments of the `#[Constrained]` attribute in the Claude PHP SDK: `minimum`, `maximum`, `multipleOf`, `minLength` and `maxLength`. In a model for structured outputs (Claude responses that follow a JSON schema), each of them goes through three steps. The SDK removes it from the schema sent to the API, appends it to the field's description, and validates the response against it.

```php
#[Constrained(minLength: 3, maxLength: 40)]
public string $nickname;
```